**"Skills must be enabled in order to use plugins."**

A member of a Claude Team or Enterprise organization may meet a notice like this one in claude.ai, on Customize > Plugins or on the sidebar's Plugins page. It appears when the organization has turned plugins and skills off for everyone. In that state, adding and using plugins in claude.ai is unavailable, and the skills that belong to the organization are switched off too. The control behind it is the plugins and skills switch under Policy in Organization settings, which an Owner can turn back on.